The Compliance API is turned on for an organization as soon as that organization gets access to Enterprise Frontier Safeguards (EFS), in beta on Claude Platform. EFS itself stays off in every workspace at that point. Access and activation are separate parts of setup: after access is granted, an Organization Admin goes to the Claude Console and turns EFS on for each workspace that should use it.